Mei runs platform operations for a small team. She already has a container set up through the Claude API and now needs to put a new credential into it, then see everything that it holds. The container is a vault, and the beta Vaults API handles both tasks through the vault's credentials path.

```
POST /v1/vaults/{vault_id}/credentials    Create a Credential
GET  /v1/vaults/{vault_id}/credentials    List Credentials
```

POST on this path creates a credential in the vault, and GET lists that vault's credentials. Both calls need the `vault_id`, because the credentials path is nested under a specific vault. Mei substitutes her vault's identifier, sends `POST /v1/vaults/{vault_id}/credentials` to add the credential, and follows it with `GET /v1/vaults/{vault_id}/credentials` to view the list.